The alts-brief skill in Anthropic's Claude for Financial Advisors plugin has one required input, the client or household name. Two inputs are optional. The first is an as-of/cutoff date, for an advisor who wants the "recent activity" portion of the brief anchored to a specific date; the default is since the last brief, or the trailing 12 months if this is the first one. The second is a specific fund or manager to focus on when only part of the alternative-investments book is wanted.